**Q: I'm new to ops and was asked to write up how we handle departing employees. Is there something in the Operations plugin for turning a process into proper documentation?**

Use `/process-doc`. In the Operations plugin from Anthropic's anthropics/knowledge-work-plugins repository, this command documents a business process as flowcharts, RACI matrices, SOPs and runbooks. An SOP is a standard operating procedure, and a RACI matrix shows who is responsible, accountable, consulted and informed.

The plugin's README gives an example that matches your task:

```
/process-doc employee offboarding
```

You then describe the process or walk Claude through it. The result is a complete SOP with a flowchart, a RACI matrix and step-by-step procedures.